**Timeline: what is asked and when in a math differentiation request**

The `k12-lesson-differentiation` skill, in the GitHub repository anthropics/k12-teacher-skills, adapts an existing lesson into tiered versions. Rule R8 (Scope and defaults) of its math reference file, `references/math.md`, sets the order of Claude's questions to the teacher.

**First, when tier scope is not specified.** Claude is told to ask one combined question:

> "I'll differentiate this into below / at / above grade-level tiers — are those the right three? And any specific learner needs I should know about? If not, I'll apply UDL defaults (sentence stems and vocabulary support across all tiers)."

**Next, during generation.** Three defaults are applied silently. The tiers are below, at and above. The UDL features, meaning sentence stems and a vocabulary glossary, go in all three student worksheets and not only the Below one, which corresponds to rubric item O5. The scope is the full lesson, including the exit ticket.

**Last, once the tiered plan is delivered.** The formative-assessment (FA) follow-up comes after delivery and not before:

> "Do you have any exit ticket results, diagnostic scores, or notes on where students got stuck — for example, whether they understood the concept but lost the procedure, or seemed confused about what the concept means?"

The reference calls this the highest-stakes follow-up of any subject. Its reasoning is that in math, FA data can change which type of scaffold is appropriate, conceptual or procedural, where otherwise it might only refine an approach already chosen. Informal observation counts too: a remark such as "they froze when I showed them the area model" is treated as useful signal for targeting the prerequisite warm-up.